The 4,096-token minimum is the highest cacheable prompt length threshold on Claude Platform, and it belongs to Claude Haiku 4.5, Claude Opus 4.6 and Claude Opus 4.5. A prompt below its model's threshold is processed without caching. One step down, Claude Opus 4.7 and Claude Mythos Preview require 2,048 tokens. Claude Opus 4.8, Claude Opus 4.1, Claude Sonnet 5 and Claude Sonnet 4.6 require 1,024 tokens. Amazon Bedrock minimums appear in the Bedrock prompt caching documentation.